**When I change an external key config through the Claude API, do I have to resend every field? And is there some way to test the config against our KMS?**

You don't need to resend everything. Update External Key is a partial update, so any field you omit is left unchanged. For testing, a separate Organization endpoint named Validate External Key validates an external key config against the customer's KMS.

```
POST /v1/organizations/external_keys/{external_key_id}
POST /v1/organizations/external_keys/{external_key_id}/validate
```

The first path performs the update. The second, which adds `/validate` after the config's ID, performs the validation.